**Code execution files and the iteration limit**

Suppose Claude has written files with the code execution tool, and the Messages API then pauses the turn because the server-side loop used up its iterations (`stop_reason: "pause_turn"`). For those files to remain part of the turn, the follow-up request needs one more item besides the messages and tools. The application looks at the paused response for a `container` and, when one is present, returns its ID with the request that continues the turn.